**Q: My plan is to loop over everything in my Claude API `tools` array and switch on strict mode for each one. Any reason that wouldn't work?**

It depends on what the array holds. The `strict` property enables strict tool use, which makes tool names and inputs follow your tool definitions. It is available on all tools except four:

- `mcp_toolset` (the MCP connector)
- `computer_toolset_20260801`
- `browser_toolset_20260801`
- the wait tool, `wait_20261101`

Skip those in your loop. The API rejects `strict: true` on either client toolset entry with an `invalid_request_error`, and it returns a 400 error if the wait tool carries `strict`. Also check your custom tools: a user-defined tool with `strict: true` can't list a code execution caller in `allowed_callers`.